AR aging, in the business-pulse output template of Anthropic's Small Business plugin, is the breakdown of accounts receivable (money that customers owe) into three age buckets. The first covers 0–30 days and has no flag. The second covers 31–60 days and is flagged yellow if nonzero, and the third covers 61+ days and is flagged red if nonzero. `{{CCY}}` below is the currency code.

```markdown
**AR aging**
- 0–30 days: {{CCY}} {{AR_0_30}}
- 31–60 days: {{CCY}} {{AR_31_60}} {{🟡 if nonzero}}
- 61+ days: {{CCY}} {{AR_61}} {{🔴 if nonzero}}
```